**Briefing: forward-looking writing in Task 5 of the initiating-coverage skill**

Three pieces of new forward-looking prose close Phase C (Financial Analysis) of Task 5, the report assembly step of the initiating-coverage skill in the equity-research plugin of Anthropic's financial-services repository. Each draws on the Excel financial model built in Task 2.

*Projection Assumptions, 2,000-3,000 words, marked critical.* Claude is instructed to read the Scenarios and Revenue Model tabs and write specific, quantified assumptions. Every major product gets 8-12 points and every major region gets 6-8. Margin, opex (operating expense), capex (capital expenditure) and working capital assumptions are also required.

*Scenario Analysis, 1,500-2,000 words, marked critical.* This piece has four parts:
- The Bull Case runs 500-700 words and covers specific parameters, catalysts, probability and valuation.
- The Base Case runs 300-500 words and presents the most likely scenario with its rationale.
- The Bear Case runs 500-700 words and covers downside triggers, parameters, probability and valuation.
- The Scenario Comparison runs 200-300 words.

A comparison chart goes with the text, along with a table from the Scenarios tab that has Bull/Base/Bear columns and key metrics as rows.

*Key Growth Drivers, 800-1,200 words.* Claude writes about 3-5 drivers, each with a specific quantified opportunity. Timelines and milestones are included, and the text references specific data from the model.

*Expected output.* By the workflow's count, Phase C as a whole completes pages 18-30, which is about 13 pages holding 5-7K words, 7-8 charts and 6-8 tables. Phase D, Valuation Analysis, then completes pages 31-40, about 10 pages with 3-4K words, 5-6 charts and 4-5 tables.